Declaring a JSON body, naming the API version, sending the beta value and authenticating take one header each when curl creates an agent on `api.anthropic.com`. The body type is `Content-Type: application/json`, the version is `anthropic-version: 2026-10-21`, the beta value is `anthropic-beta: managed-agents-2026-04-01`, and the credential is `Authorization: Bearer $ANTHROPIC_API_KEY`. These four make up the header set in the example call to Create Agent, the Claude API's beta Managed Agents endpoint at `POST /v1/agents`.